**The `content` array in a TypeScript Claude Agent SDK tool result**

`content` is the field in which a custom tool handler returns its result after a successful call. It is an array of blocks, and each block declares its `type`. A text block has `type: "text"` and carries its string in `text`. The `convert_units` handler below returns one text block with the converted number formatted to four decimal places; `fn` is the conversion function it looked up.

```typescript
const result = fn(args.value);
return {
  content: [
    {
      type: "text",
      text: `${args.value} ${args.from_unit} = ${result.toFixed(4)} ${args.to_unit}`
    }
  ]
};
```